**I heard SEP-1330 killed `enumNames`. Did that proposal break my server's existing enum schemas?**

It did not remove the property. SEP-1330, the Model Context Protocol (MCP) proposal created on 2025-08-11, presented its `EnumSchema` changes as minor, non-breaking improvements. The existing schema, which uses the non-standard `enumNames` property for display titles, was kept and labeled "Legacy", with support continuing for the time being. The plan was to mark it deprecated once MCP had a proper deprecation strategy. The legacy interface's comment did warn of removal in a future version and pointed to `TitledSingleSelectEnumSchema` as the replacement. For the status of `enumNames` today, rely on the current MCP specification and its changelog, since the SEP omits later changes.